No filters or grouping are needed to get a week of organization-wide Claude API usage in one-day buckets. A start time, an end time and a bucket width go in the URL, while the `anthropic-version` and `x-api-key` headers carry the version and an Admin API key:

```bash
curl "https://api.anthropic.com/v1/organizations/usage_report/messages?starting_at=2025-01-08T00:00:00Z&ending_at=2025-01-15T00:00:00Z&bucket_width=1d" \
  -H "anthropic-version: 2026-10-21" \
  -H "x-api-key: $ANTHROPIC_ADMIN_KEY"
```

For Claude Console organizations, this is the quick-start call of the legacy Usage and Cost API.